**I assumed `ANTHROPIC_API_KEY` overrides whatever my C# code asks for. Does it still beat a named profile?**

No. In the Anthropic C# SDK v13, which uses Claude API version `2026-10-21`, a credential supplied in code is the one the client uses. Once you pass `ApiKey`, `AuthToken` or `ClientOptions.Credentials`, the client reads no credential environment variable and no profile on disk.

Asking for a profile by name follows the same principle:

```csharp
AnthropicCredentials.Resolve(profile: "name")
```

This call now returns the credentials of the profile you named, even on a machine where `ANTHROPIC_API_KEY` or `ANTHROPIC_AUTH_TOKEN` is set. You don't have to unset those variables to get that profile's credentials.